# Review notices in the Claude API's beta Compliance API

A review notice is a message that Anthropic sends to an organization, either about specific compliance review cases or about the organization as a whole. The List Review Notices endpoint, `GET /v1/compliance/review/notices`, returns these notices for the organizations that the calling API key can reach. Unless another order is requested, the newest notice comes first.

An Admin API key with the `read:compliance_review_cases` scope can call the endpoint. Visibility follows case access: a notice appears only when the key can read every case that the notice lists in `case_ids`.

The simplest request sends a version header and the key as a bearer token:

```bash
curl https://api.anthropic.com/v1/compliance/review/notices \
    -H 'anthropic-version: 2026-10-21' \
    -H "Authorization: Bearer $ANTHROPIC_API_KEY"
```

Each notice in the response's `data` array has these fields:

| Field | Meaning |
|---|---|
| `type` | Always `compliance_review_notice` |
| `id` | The notice's unique ID (`rvn_...`) |
| `case_ids` | IDs of the cases that the notice concerns (`rvc_...`) |
| `created_at` | When Anthropic sent the notice |
| `kind` | What sort of notice it is |
| `message` | The text of the notice |
| `organization_id` | UUID of the organization that the notice is for |
| `respond_by` | The time by which Anthropic asks for an answer, or null |

The `kind` field is an object rather than a string, and its `type` takes one of four values. With `response_requested`, Anthropic asks you to respond to the cases in `case_ids`. A `warning` warns the organization, and a `question` asks it something. An `action_taken` notice reports that Anthropic took an action, such as a suspension.